**Tracing tokens to individual Claude Managed Agents sessions**

To learn which Claude Managed Agents session consumed which tokens, break the organization's usage out by session. The Claude API's beta endpoint `GET /v1/organizations/analytics/usage` does this when the request adds `group_by[]=session_id`. Each resulting row names its session in `group.session_id`. Usage that did not run inside a managed session comes back with null in that field, and requests without the grouping never populate it. Calls need an Admin API key or a key with the `read:analytics` scope; organizations with HIPAA readiness enabled receive a 400 error.